An agricultural advice service tested its handling of declined requests in one setup and now plans to run Claude in a second mode and on another platform. The lead engineer's plan is to copy the retry code over unchanged.

The part to check first is fallback credit redemption. Fallback credit on Claude Platform is tied to a credit token that some refusals have, and a retry that meets the matching conditions redeems it. How redemption is handled is documented per mode and per platform, so a test in one environment does not settle the question for another. The engineer lists each mode and platform that the advice service will use, looks up each one in the Fallback credit redemption reference, and adjusts the retry code wherever the documented handling calls for it.